**Required context for case practice with Claude**

The required context for consulting case practice with Claude is the case material itself, for example a practice case problem saved as a PDF. Once the file is uploaded, Claude can analyze the case, locate the relevant data points, and build the tools needed to practice effectively. Supplying these files is what makes the resulting practice materials tailored to that particular case.